**The organization Webhooks API (beta) in the Claude API**

The organization Webhooks API is a beta part of the Claude API that manages an organization's webhook endpoints. Every route sits under the path `/v1/organizations/webhooks`. It offers six operations: create, list, get, update, delete and regenerate signing secret.

```
POST   /v1/organizations/webhooks
GET    /v1/organizations/webhooks
GET    /v1/organizations/webhooks/{webhook_endpoint_id}
POST   /v1/organizations/webhooks/{webhook_endpoint_id}
DELETE /v1/organizations/webhooks/{webhook_endpoint_id}
POST   /v1/organizations/webhooks/{webhook_endpoint_id}/regenerate_signing_secret
```

The lines above follow the same order as the six operation names.